Upload first, refer to it second: that is the order for giving Claude a file through the Files API in Ruby. The message request carries an identifier, which the earlier upload step produced. In the Anthropic Ruby SDK (1.64.0 or later, no beta header), step one is `client.files.upload`, and step two is `client.messages.create` with the upload result's `id` passed as `file_id`.

```ruby
require "pathname"

uploaded = client.files.upload(
  file: Anthropic::FilePart.new(Pathname("lease.pdf"), content_type: "application/pdf")
)

client.messages.create(
  model: :"claude-opus-5-6",
  max_tokens: 16000,
  messages: [{
    role: "user",
    content: [
      { type: "document", source: { type: "file", file_id: uploaded.id } },
      { type: "text", text: "List the key dates." }
    ]
  }]
)
```